# Troubleshooting: `Unable to read managed policy settings.` in Claude Code

**Symptom.** Claude Code quits at startup. The message opens with `Unable to read managed policy settings.` and closes with a line of the form `Detail: <source>: <reason>`.

**Cause.** Your organization deploys managed settings, the policy that administrators push to a machine. One deployed source is present but couldn't be read, for a reason such as an I/O error rather than the operating system denying access. No other admin source provides a policy, so Claude Code stops rather than run without one that might apply.

**Step 1: check for a timeout.** If the text includes `Reading them timed out` or `The read did not finish`, launch Claude Code again. Contact your administrator if it keeps happening. On macOS, a timeout such as `plutil timed out after 5 seconds` can occur even when the managed preferences profile is valid, so a timeout alone doesn't show that the profile is broken.

**Step 2: check your version.** Before v2.1.321, a `Detail:` line reading `plutil did not finish converting it` can mean that reading a valid profile timed out. Update to v2.1.321 or later. Those versions name the cause and read the profile a second time after a timeout.

**Step 3: handle any other reason.**

- If you administer the machine, correct whatever the `Detail:` line names so that the deployed source becomes readable, or remove that source.
- If you don't administer it, send the message to your administrator.